**One data set, several views in the email agent demo**

Meeting data can be useful as a week calendar, as a list of upcoming events, or as a timeline. The proposed design for the email agent demo in `anthropics/claude-agent-sdk-demos` serves all three views from a single piece of UI state, the persistent data with the ID `meeting_calendar`. Three React components are paired with it: `calendar-week-view.tsx`, `upcoming-events-list.tsx` and `event-timeline.tsx`. Letting one state drive several visualizations is the benefit that the demo's UI State and Components Specification labels reusability.